**Case study: four members, four results from the user preferences endpoint**

An administrator calls the Compliance API's beta endpoint `GET /v1/compliance/organizations/{org_uuid}/user_preferences` for a Claude Enterprise organization, first with no filters and then with `include_unset=true`. The endpoint reports `conversation_preferences` (claude.ai instructions) and `cowork_global_instructions` (Cowork instructions). A domain claim, mentioned below, asks people to move their personal account's data into an organization or to start fresh without it.

| Member | History | Default list | `include_unset=true` |
| --- | --- | --- | --- |
| Ana | Saved claude.ai instructions only | Listed with her text | Listed with her text |
| Ben | Saved nothing | Absent | Both values `null` |
| Chen | Started fresh in a domain claim, then saved new instructions | Absent | Both values `null` |
| Dee | Began moving personal data in August 2026 and never finished | Absent | Both values `null` |

Ana qualifies for the default list because one value is set and nothing is withheld. Her instructions are account-level, so any other Claude Enterprise organization she belongs to returns the same text.

Chen and Dee are withheld cases. Withholding covers both fields and has three triggers: choosing to start fresh in a domain claim, missing the deadline to respond to one, or starting a move of personal account data into an organization before September 1, 2026 (UTC). An unfinished move counts, and so does a move made without any domain claim. The organization involved can be outside the administrator's parent organization. Chen's later instructions change nothing, because the endpoint keeps treating him as having none.

Ben's, Chen's and Dee's instruction fields look alike in the response, which carries no marker for withholding. Neither an absence nor a `null` proves that a member has no instructions.